**Is there a proper Mac app for Claude Duet, or do I have to keep a browser tab open all day?**

There is one. Claude Duet for Mac is a desktop app that gives Claude Duet its own window. It uses the same account you use on your phone and the web, so the chats and tasks you have there are the ones you see on the Mac.

The app is available on Pro, Max, Ultra, and Team plans. Enterprise plans get it in the private beta. Your Mac also needs Apple silicon and macOS 26.5 or later to run it.